One or two well-chosen fixed parameters is the "just right" range for a research project, recognizable when the scientist can explain why the constraint matters, has alternatives should one approach fail, and feels energized by it. With only 0–1 very broad parameters fixed, the symptoms are paralysis over where to begin, a highly generic project statement, avoidance of commitment and decision fatigue. Both ranges are set out in the "Goldilocks Test" of the Parameter Fixation Strategy, in the scientific-problem-selection skill of Anthropic's Bio-Research plugin.